October 31, 2026 (Pacific Time) is the cutoff: Team and Enterprise organizations created before it see no change, while members of most organizations created on or after it start with Claude remembering by default. An exception covers any member who had earlier switched the feature off with the same account, for whom it remains off. Owners retain the power to disable it organization-wide in Organization settings. Anthropic published these terms as an update on Claude's memory.